Claude's memory tool entered beta on September 29, 2025. Its function was to let Claude store information and consult it across conversations, rather than within a single one. The beta header requirement for the memory tool on the Claude API was removed later, in a change dated February 17, 2026.